# Interview practice: what does the Anthropic Python SDK do without being asked?

**Prompt.** "You create `client = Anthropic()` with no options. Name four things the Anthropic Python SDK handles for you, and say what control you have over each."

**Model answer.**

*API versioning.* Every request carries an `anthropic-version` header that the SDK fills in with the API version for that major version of the SDK. I can replace it on the client with `default_headers={"anthropic-version": "My-Custom-Value"}`, or on a single call with `extra_headers={"anthropic-version": "My-Custom-Value"}`. I would be cautious, since overriding default headers might produce incorrect types and other unexpected or undefined behavior in the SDK.

*Repeat attempts.* For errors that qualify for a retry, the SDK tries up to two more times, which makes three attempts at most. It honors the wait given in the `retry-after` header and otherwise applies a short exponential backoff. The `max_retries` option adjusts the count.

*Idle connections.* The SDK turns on a TCP socket keep-alive option so that idle connection timeouts on some networks have less impact. Supplying my own `http_client` option to the client can override that.

*Paging.* List methods in the Claude API are paginated, yet one loop covers all pages because the SDK fetches more of them as needed:

```python
all_batches = []
for batch in client.messages.batches.list(limit=20):
    all_batches.append(batch)
```

With the async client, I write `async for` in place of `for`.